A team that wants to analyze its customer feedback and voice of customer data inside Claude can look in the Claude marketplace for a listing with the tagline "Get answers from unified feedback of your customers." That listing is Enterpret. Adding it links Enterpret with Claude so the feedback can be examined there.